Claude Code cloud sessions, by default, isolate shell commands and file edits in a virtual machine (VM) hosted by Anthropic. They require neither Docker nor any setup, which makes them the option for using Claude Code from a device with no local setup. Two requirements apply: a Claude subscription, and a connected GitHub account in order to clone a GitHub repository.